**Letting Claude call custom tools in parallel**

To let Claude batch calls to a custom tool together with other read-only calls in the Claude Agent SDK, mark the tool as one that leaves its environment unchanged. The annotation for this is `readOnlyHint`, which stays `false` unless you set it. Reserve `true` for tools with no side effects, since the setting does not block the tool's handler from writing. In Python it is passed to the `@tool` decorator, and TypeScript accepts it in the fifth argument of `tool()`.

```python
from claude_agent_sdk import tool, ToolAnnotations


@tool(
    "get_temperature",
    "Get the current temperature at a location",
    {"latitude": float, "longitude": float},
    annotations=ToolAnnotations(readOnlyHint=True),
)
async def get_temperature(args):
    return {"content": [{"type": "text", "text": "..."}]}
```